In a command-line tool that writes commit messages with Claude, `httpx` is imported for one purpose: building a timeout object. The maintainer, moving to the `anthropic` Python SDK 1.x, would like to avoid importing an HTTP library at all.

The SDK's own exports make that possible. `anthropic.Timeout`, `anthropic.DefaultHttpxClient`, `anthropic.DefaultAsyncHttpxClient` and `anthropic.DefaultAioHttpClient` are unchanged in 1.x and already based on `httpx2`, the maintained fork of `httpx` that the SDK now uses. They are the preferred choice wherever they let a module drop the import entirely.

```python
from anthropic import Anthropic, DefaultHttpxClient, Timeout

client = Anthropic(
    timeout=Timeout(60.0, connect=5.0),
    http_client=DefaultHttpxClient(proxy="http://proxy.example"),
)
```

This module names neither `httpx` nor `httpx2`. One that builds a transport such as `HTTPTransport` still takes it from `httpx2`.